A release engineer sets up Anthropic's Engineering plugin from the knowledge-work-plugins repository and goes looking for a ready-made connection to the system that builds and ships his team's code. He finds included servers for chat, source control and monitoring, but none for his Jenkins pipelines.

He has not missed anything. CI/CD, written `~~CI/CD` in plugin files, is the only one of the Engineering plugin's seven connector categories with no included MCP server; its entry in the connectors table shows a dash. The plugin does list options the user can connect: CircleCI, GitHub Actions, Jenkins and BuildKite.

To fill the category, he connects an MCP server for Jenkins himself, and the placeholder `~~CI/CD` then refers to it. The other six categories, from Chat to Incident management, each come with at least one included server.